The gotchas reference for `crm-autopilot`, a skill in Anthropic's small-business plugin, describes duplicate deals as very hard to untangle in HubSpot. It names three problems. Duplicates split activity history across records, they confuse reporting, and the owner usually notices them only weeks later, when a forecast looks wrong. These costs are the stated reason the skill has Claude ask the owner rather than auto-create a deal when the right one can't be resolved.